**Q: My app has `phone:read`, so I figured I could pull the whole company's Zoom Phone call history with it. Am I right?**

No. In the Classic OAuth Scopes reference of the Zoom plugin (Anthropic's knowledge-work-plugins repository), `phone:read` is described as "View your phone information", and the account-wide communication APIs are missing from its list. They appear under `phone:read:admin`, "View all users' phone information". For calls, those are Get account's call logs, Get account's call history and List call logs. For recordings, they are Get call recordings and Get recording by call ID. Get account voicemails, Get account's SMS sessions and Get account's fax logs complete the group.